For a class presentation, a health economics student needs a rough number for what it costs an American patient to find out which long-term illness they have, and she needs to know whose number it is. One estimate comes from Juno, the company behind an AI health assistant for people with chronic illness. By Juno's own figures, getting a chronic illness diagnosis in the U.S. is often slow and expensive, on the order of $30,000 per patient. The number appears in Anthropic's customer case study of Juno and should be attributed to the company. It is an approximate magnitude, and it applies to the U.S. Juno, whose voice and text agents run on Claude, names diagnosis as its larger goal and wants to compress the path to it.